**Unicode issues on the Zoom Video SDK command channel**

Unicode trouble in command channel messages comes from an encoding mismatch, according to the Windows Video SDK example in the partner-built Zoom plugin from Anthropic's knowledge-work-plugins repository. To avoid it, text handed to the channel should be wide text throughout, including literals such as the one in this call:

```cpp
m_cmdChannel->sendCommand(user, L"message");
```

In practice the advice amounts to using `std::wstring` consistently across the app's command code.